The federal tax review in TurboTax is the step where customers see a summary of their return. At this step, the combined work of Intuit, Anthropic and Amazon Web Services (AWS) provides simple explanations of tax calculations. Anthropic's Intuit case study says the explanations help users better understand how their tax result is calculated and feel assured that their taxes were completed correctly.